**Create Skill on Microsoft Foundry**

On Microsoft Foundry, the beta Create Skill endpoint is at `https://$ANTHROPIC_FOUNDRY_RESOURCE.services.ai.azure.com/anthropic/v1/skills`, where the variable holds the Foundry resource. The request posts multipart form-data and includes `anthropic-version: 2026-10-21`. Authentication uses an `api-key` header set to `$ANTHROPIC_FOUNDRY_API_KEY`, rather than the `Authorization: Bearer` header used when creating a Skill at `api.anthropic.com`.

```bash
curl https://$ANTHROPIC_FOUNDRY_RESOURCE.services.ai.azure.com/anthropic/v1/skills \
    -H 'Content-Type: multipart/form-data' \
    -H 'anthropic-version: 2026-10-21' \
    -H "api-key: $ANTHROPIC_FOUNDRY_API_KEY" \
    -F 'files[]=@/path/to/file'
```